**The `reasoning` message part**

`reasoning` is the OpenTelemetry GenAI message part that stands for a `thinking` content block in the message attributes of Claude API and Anthropic SDK spans. The part leaves out the `thinking` block's signature. It doesn't occur in Claude Managed Agents spans at all: the `agent.thinking` event doesn't include the thinking content, so those spans have nothing to put in a `reasoning` part.